GitHub's Markdown rendering strips Claude Code deep links, the `claude-cli://` URLs that open a Claude Code terminal session. This applies in READMEs, issues, pull requests, and wikis. A link written like this:

```markdown
[label](claude-cli://...)
```

appears on the page as just `label`, with nothing to click and the URL removed. GitHub is one of several Markdown renderers that permit only `http` and `https` links and discard every other URL scheme.